Writing applications goes faster when the evidence is already sorted: finished projects with their metrics, each skill with a proficiency level and proof, achievements stated in numbers, behavioral interview stories tagged by competency such as Leadership or Collaboration, and a record of courses, books and workshops. Claude can organize these as separate tabs of one Excel (XLSX) workbook. That backward-looking file is what Claude Academy's career planning example names the Skills Portfolio Log.